Retail organizations that are making progress with AI no longer treat three common obstacles as grounds for waiting, Anthropic says. One is talent: people who grasp both retail operations and AI capabilities are difficult to find and more difficult to retain. Another is seasonality, since demand cycles make ROI (return on investment) hard to model. The third is fragmentation, with e-commerce, point-of-sale (POS), inventory and customer relationship management (CRM) systems never designed to work together. Anthropic lists these barriers beyond investment in the article announcing its Enterprise AI Transformation Guide for Retail.